# Code Review: Notes for a Claude API Organization Lookup

A teammate submitted integration notes for the Claude API's Get Current Organization endpoint, `GET /v1/organizations/me`. The notes included this sample of a successful (200) response:

```json
{
  "id": "12345678-1234-5678-1234-567812345678",
  "name": "Organization Name",
  "type": "organization"
}
```

They also proposed three rules: treat `anthropic-version` as a required header, use `type` to tell one organization from another, and model the response with only `id` and `type`.

**Comment 1: the sample is correct.** It matches the shape of a 200 response from this endpoint, a flat JSON object describing the organization associated with the authenticated API key.

**Comment 2: the header rule is too strict.** `anthropic-version` is the one header listed for `GET /v1/organizations/me`, and it is defined as an optional string. Sending it is fine, for example as `anthropic-version: 2026-10-21`, but the notes should call it optional for this endpoint.

**Comment 3: `type` cannot distinguish organizations.** That field states the object type, and for organizations its value is always `"organization"`, which is also the default. Two keys from two different organizations would both produce the same `type`. The organization's ID is in `id`, so compare that field.

**Comment 4: the response model is missing a field.** The endpoint returns an `OrganizationInfo` object made up of `type`, `id` and `name`. The sample in the notes shows all three, so the model should include `name` alongside the other two.

Requested changes: mark the header as optional, compare organizations by `id`, and add `name` to the model.